**Linked billing for owners who are invoiced**

Linked billing, part of the Claude Platform OAuth beta, lets customers link their organizations to an app. It offers a shorter publishing path when the app owner has invoiced billing, meaning Anthropic invoices the organization for API usage and the organization buys no prepaid credits. The shortcut does not remove testing. A new app begins there, only its named test users can link, and each of them has to set a monthly spend cap of $50 USD or less. Behavior can change while the feature is in beta.